Ingrid is a cloud architect at a logistics group where one division builds on Amazon's cloud, another on Google's and a third on Microsoft's. A project needs Claude to take in very large inputs, and she wants to know whether any division has to change providers.

At the general availability announcement, Anthropic said the 1M-token context window for Claude Opus 4.6 and Claude Sonnet 4.6 was available on the Claude Platform natively and through Amazon Bedrock, Google Cloud's Vertex AI, and Microsoft Foundry. Each of her divisions therefore had a route to 1M context on its own cloud.

One detail differs. For the expanded limit of up to 600 images or PDF pages per request, Anthropic named the Claude Platform, Microsoft Foundry, and Vertex AI, and that list did not include Amazon Bedrock.